`meetingNumber` and `userName` are the two fields of `joinMeeting` that wrapper validation requires, according to the React Native join-meeting example in the Zoom plugin, a partner-built Claude plugin in the anthropics/knowledge-work-plugins repository. The wrapper is the package `@zoom/meetingsdk-react-native`, which supplies `useZoom` and, through it, the `joinMeeting` call. Both required fields appear in the example alongside `password` and `userType`:

```tsx
import { useZoom } from '@zoom/meetingsdk-react-native';

const zoom = useZoom();

await zoom.joinMeeting({
  userName: 'participant-name',
  meetingNumber: '123456789',
  password: 'meeting-password',
  userType: 1,
});
```